A startup offers fixed-price patent landscape reports. One report might involve a handful of background agents and another might involve many more, so the cost per job is hard to predict. The developer has been watching usage by hand and worries about a broad query eating the margin.

The reports run as dynamic workflows in Claude Managed Agents (beta), programs the agent writes to run many agents in phases and combine their results. Every agent in a workflow run uses tokens, so each one adds to the spend. The control for this is a session budget, which caps the session's spend with workflow runs included.

The unit matters when choosing the number. A Managed Agents budget's amount is in cents: "500" means $5, and a $20 cap is "2000". Entering "20" would cap the session at twenty cents.